After a disputed purchase order, an internal auditor finds an AI agent's serial number in the log. The team that runs the agent says something else could have written that number. The auditor needs records that cannot be disowned so easily.

What he is after is non-repudiation, meaning that an action cannot credibly be denied by the party that performed it. Anthropic's guide "Zero Trust for AI Agents" says cryptographic identity is what makes non-repudiation possible. In its words, "unique identifiers alone are a labeling exercise," so even the Foundation tier, the guide's minimum viable security, now requires identifiers to be cryptographically rooted so that identity forgery is actually hard.

Hardware-backed identity, such as credentials stored in hardware security modules or trusted platform modules, makes this stronger still. For any production system reachable from the internet, Anthropic increasingly recommends hardware-backed identity as the target state.